A customer's deployment role can be locked out of an Enterprise Frontier Safeguards (EFS) bucket purely because of what it is called. The bucket policy lets through path-less roles from the same AWS account named `anthropic-efs-<RoleDigest value>-` plus a suffix (`RoleDigest` being the stack's 20-character digest), and denies all other roles starting the same way. When naming your own roles that must reach the bucket, keep both the name and the path free of `anthropic-efs-`.